**We already have a hosted login page offering Sign in with Claude. How should it hand control back to our desktop app?**

Your page must act as the app's OAuth server, as RFC 8252 describes. The app sends its own `state` and code challenge when it opens the page. The page gives back only a single-use code, and only by redirecting to a registered URI that the app receives on the device. Match that URI exactly, except for a local URI's port. If an HTTPS URI opens in a browser instead, its server discards the code and redirects to an error page. On return, the app checks `state` and redeems the code with its verifier. Sign in with Claude is in beta.